Before an offer letter is uploaded to DocuSign, Claude needs to know whether the user is signed in. The prescribed order is to arrive at `https://app.docusign.com`, check at once for a login screen, and, if a prompt appears, stop and ask the user to log in, resuming only after they confirm. Attempting the upload without that check is marked as the bad pattern. This rule is the first pitfall, "DocuSign login state," in the gotchas file of the job-post-builder skill from Anthropic's small-business plugin.